**Teaching Claude a specialized workflow**

When the goal is to teach Claude a specialized workflow, and to do so in a form that can be used again, the fitting tool is a reusable set of instructions. In Claude, these instruction sets are called Skills. If the goal is instead a finished output to edit, reuse, or share, like a slide deck or a prototype, the matching Claude feature is an artifact.